**Deploying an exported Claude registry file as user policy**

An admin who wants per-user policy from a registry file exported for a third-party (3P) Claude Desktop deployment must first swap `HKEY_LOCAL_MACHINE` for `HKEY_CURRENT_USER`. Left as exported, the file sets machine policy and requires administrator rights to import. This extra step dates from 2026-10-13, when version 2.37337.1 moved the Setup window's `.reg` export from user policy to machine policy.